**Forum answer: "Did my script cancel our accepted risk?"**

> My script reads the Compliance API's Security posture endpoint every hour. Directory sync used to come back as `failed_check_accepted_risk`, and today that status is gone. Did all that reading end the attestation?

No. A call to `GET /v1/compliance/organizations/{organization_id}/security_posture` ends no attestation, however often you make it, and it does not save the result either. What it does leave is a `compliance_api_accessed` activity, one per request. That is recorded when you use a key for the parent organization or a key for a single organization on Claude Enterprise, the request passes the key, scope, and version checks, and no query parameter is present.

So look elsewhere. If you kept an older response, print the same fields from both files:

```bash
for f in before.json after.json; do
  jq '.controls[] | select(.id == "directory_sync_enabled")
      | {status, rating, current_value, desired_state}' "$f"
done
```

Some explanations to work through:

1. **Anthropic reworded the current value.** An accepted risk on a current value is not in effect once Anthropic rewords that value. Different text in `current_value`, with no edit by your administrators, points this way.
2. **Anthropic changed a recommended value.** A result can shift for this reason with your organization's settings untouched.
3. **Someone did change the setting.** Ask your administrators when they last edited it.

One caution if a colleague edits the setting now and you rerun the script to confirm. Controls are evaluated at the time of the call, yet a change from the last few minutes might not show. An unchanged response right after the edit is not proof that the edit failed, so wait a little and request again.